**Need Claude Opus 4.8's token limits as numbers in Python. Strings like "1M" to parse, or ints?**

Both limits arrive as integers, so nothing needs parsing. Retrieve the model through the Models API and read two attributes:

```python
m = client.models.retrieve("claude-opus-4-8")
m.max_input_tokens   # context window (int)
m.max_tokens         # max output tokens (int)
```

For Claude Opus 4.8, the Models API reports 1000000 in `max_input_tokens` and 128000 in `max_tokens`. Keep the two apart in your code: `max_input_tokens` is the context window, while `max_tokens` on a model record is the most output tokens the model can produce. Read both with dot notation, since the Python SDK exposes them as typed attributes and bracket access raises `TypeError`.